Aiko's tutoring app rewrites Claude's standing instructions when a student moves from algebra to geometry in the middle of a session. After an upgrade, the new instructions no longer applied right away.

Her app sets `systemPrompt` in the TypeScript Claude Agent SDK. Version 0.3.267 changed `systemPrompt` recording to default on for custom prompts and for appends. With recording on, a mid-session prompt change takes effect at the next compaction rather than on the next request, which matches what she saw.

Since her lessons depend on prompt changes applying promptly, she passes `snapshot: false`, which keeps per-request rendering of the system prompt. An app whose prompt can wait until the next compaction to change needs no option, because recording is the default from version 0.3.267.